**Q: Claude suggested three rules for relaxing my checks once a future model passes my benchmark. The course example says three passing runs, so is three always the right number?**

Three runs in a row is only the example in the Claude Academy course AI Fluency for Scientists (beta). The number should follow the stakes: the more a mistake would cost, the more passing runs in a row you should require. To refine a rule, pick the one that matters most to you and push back on it by asking what would go wrong if you acted too early. Checks that protect patients or that a regulator requires stay in place however many runs pass.